**Where's the code for MCP Apps?**

*Which repo? I want to read the implementation and some samples.*

The repository is `modelcontextprotocol/ext-apps` on GitHub, at https://github.com/modelcontextprotocol/ext-apps. MCP Apps is the Model Context Protocol extension for interactive UI applications, and this one repository holds three things for it: the source code, the examples and the issue tracker. To get a local copy, clone it:

```bash
git clone https://github.com/modelcontextprotocol/ext-apps.git
```

Among the examples is `basic-host`, a test host for development, found under `ext-apps/examples/basic-host`. Since the issue tracker lives in the same repository, a problem that you notice while reading or running the code is reported there as well.